Claude Cowork can coordinate parallel workstreams for complex projects, so several strands of a larger job can move forward side by side. Cowork is the part of the Claude Desktop app that brings Claude Code's agentic capabilities to a visual interface, letting you hand off complex, multi-step tasks without a terminal. It is available on the paid plans (Pro, Max, Ultra, Team and Enterprise) on macOS, Windows and Linux (beta).